When an integration built on Zoom's Cobrowse SDK produces an error, the partner-built Zoom plugin for Claude has Claude work out the error behavior from two kinds of evidence: the official API guidance and startup diagnostics. For the details, the plugin points to an Error Codes Reference and a link labeled "API (official)". This direction comes from `troubleshooting/error-codes.md`, the "Error Codes Troubleshooting" page of the plugin's `cobrowse-sdk` skill in the GitHub repository `anthropics/knowledge-work-plugins`.